**We're still on `claude-sonnet-4-6`. Too old for the advisor tool?**

*I thought it only worked with the newest Claude models.*

`claude-sonnet-4-6` is supported. The advisor tool (beta, header `advisor-tool-2026-03-01`), which lets an executor model consult a higher-intelligence advisor model, supports these models:

- Fable: `claude-fable-5-2`, `claude-fable-5-1`, `claude-fable-5`
- Mythos: `claude-mythos-5-2`, `claude-mythos-5-1`, `claude-mythos-5`, `claude-mythos-preview`
- Opus: `claude-opus-5-6`, `claude-opus-5-5`, `claude-opus-5`, `claude-opus-4-8`, `claude-opus-4-7`, `claude-opus-4-6`
- Sonnet: `claude-sonnet-5-6`, `claude-sonnet-5-5`, `claude-sonnet-5`, `claude-sonnet-4-6`
- Haiku: `claude-haiku-5-5`, `claude-haiku-4-5-20251001`

Appearing on this list doesn't make two models compatible in any role. The executor (the request's top-level `model`) and the advisor (the tool's `model`) must form a valid pair, such as `claude-sonnet-5` advised by `claude-opus-5-6`.